Priya manages a support operations group where several people have started using AI on their own, each in a separate window. She would like structured learning about people and AI agents working together as one team, and so far she has only a folder of bookmarked articles to pass around.

Claude Academy has a course on that subject, titled "Building effective human-agent teams (beta)". It is listed among the Academy's courses, so Priya can look for it by that exact name. The word "beta" is part of the title, and the course carries that label. When she recommends it to her team leads, she should give them the full title, including "(beta)", so that they find the right course and know its status before they begin.